**Extending a key-event receiver to bucket events**

Your endpoint already gets `external_key.failed` and `external_key.recovered`, and you want storage failures delivered there too. Send all three types, because organization webhooks (Claude API, beta) treat the list in an update as a full replacement:

```json
{
  "enabled_events": [
    "external_key.failed",
    "external_key.recovered",
    "external_storage.failed"
  ]
}
```

Sending `[]` can't be used to unsubscribe from everything, since the endpoint then keeps its current types. This list, `enabled_events`, is one of five fields that `POST /v1/organizations/webhooks/{webhook_endpoint_id}` in the Admin API can edit; the others are `url`, `name`, `description`, and `state`.